An engineering manager wants her team to let Claude Code work on pull requests with few interruptions, yet every change should still get a human reviewer. She also knows their repository has bots that deploy or merge when someone types a certain comment.

Claude Code's auto mode handles both worries. In this permission mode, a classifier model reviews Claude's actions instead of the developer. By default the classifier blocks merging a pull request that no human has approved, approving Claude's own pull request, and disabling CI checks. It also blocks posting a comment that is itself a command to automation, such as `atlantis apply` or a bot's `/deploy` or `/merge`.

With Claude Code v2.1.283 or later, auto mode is the built-in starting permission mode for interactive terminal and VS Code sessions. On earlier versions, that holds only on Pro, Max, Ultra, and Team plans.